**`metadata` and `title` on `POST /v1/sessions`**

`metadata` and `title` are optional body parameters of Create Session in the beta Claude API for Managed Agents. `metadata` is a map of arbitrary string key-value pairs attached to the session, limited to 16 pairs, keys of up to 64 characters and values of up to 512 characters. `title` is a human-readable session title, a string or null, with a maximum length of 500 characters.

```json
{
  "agent": "AGENT_ID",
  "environment_id": "ENVIRONMENT_ID",
  "title": "Nightly test triage",
  "metadata": {"team": "backend"}
}
```